An administrator is retiring an old MCP server named `reports` while the team moves to its replacement, `reports__v2`. He adds `mcp__reports` as a deny rule in Claude Code, and the team soon reports that the new server's tools are blocked too.

This is how Claude Code treats those names. As a deny rule or an ask rule (one that forces a prompt), `mcp__reports` also covers every tool of a server named `reports__v2`, and so does `mcp__reports__v2`. He has two ways to cover `reports` alone. One is to write a rule per tool in the `mcp__reports__<tool>` form. If the old server has tools called `export` and `list`, that looks like this:

```json
{
  "permissions": {
    "deny": ["mcp__reports__export", "mcp__reports__list"]
  }
}
```

The other is to rename one of the two servers.